**`defer_loading` on computer use and browser use toolsets**

`computer_toolset_20260801` and `browser_toolset_20260801` are the computer use and browser use toolsets in the Claude API, each a single entry with several member tools. They handle `defer_loading`, the flag that delays loading until Claude discovers a tool through tool search, differently from ordinary tool definitions. The flag is set for each member tool inside the entry's `configs` object. A request that puts `defer_loading` on the toolset entry itself is rejected. Tool search is available on Claude 4.5 and later models.